**When to tell Anthropic support about your authorization URL**

You logged out of your product, tried again, and the two choices in Claude's connector sign-up dialog box still behave alike. Look at the authorization URL of the connector next. If it carries a hint value that you set yourself, report that to Anthropic support, because Claude won't add its own alongside it. The parameter and value that go missing in this beta flow are `idp_hint=claude`.